The Google Docs, Sheets, and Slides connectors, released in beta by Anthropic on October 6, 2026, must be turned on before a user can edit Google files from Claude. Team and Enterprise plans add a prior step: an owner or primary owner needs to enable the connectors first.